Adaeze leads a small team turning a prototype into a product that customers will use, and she wonders whether the starter's lint checks should change. The prototype came from the React + TypeScript + Vite template (`frontend-scaffold-template`) in anthropics/riv2025-long-horizon-coding-agent-demo, Anthropic's archived, unmaintained AWS re:Invent 2025 demo repository.

For production applications, the template's README recommends type-aware ESLint rules, meaning rules that draw on TypeScript type information. She removes `tseslint.configs.recommended` from the `extends` array and chooses among these entries:

```js
extends: [
  // Remove tseslint.configs.recommended and replace with this
  ...tseslint.configs.recommendedTypeChecked,
  // Alternatively, use this for stricter rules
  ...tseslint.configs.strictTypeChecked,
  // Optionally, add this for stylistic rules
  ...tseslint.configs.stylisticTypeChecked,
],
```

`recommendedTypeChecked` is the direct replacement, `strictTypeChecked` is the alternative for stricter rules, and `stylisticTypeChecked` is an optional addition for stylistic rules.